**Q: A dashboard of ours was fed by invocation metrics pulled from Claude's Bedrock stream. It went blank after we upgraded the Python package. Did I misconfigure something?**

No, the SDK changed. When streaming from Amazon Bedrock, the `anthropic` Python SDK 1.x skips event types that it does not know, whereas 0.x yielded them to your loop. The only known case is the `amazon-bedrock-invocationMetrics` frame, which is where your numbers came from. Code that consumed that frame loses the metrics on 1.x, and the SDK asks users in that position to open an issue. Your project has to decide how to handle the loss, so raise it with whoever owns the dashboard.

The change also makes some code unnecessary: anything that existed only to filter those frames out of the stream can be deleted.